Where does the session ID go? A developer building a board-game rules assistant expects to open a chat once and then send only each player's newest question, but finds no stored conversation to attach to.

The Claude Messages API is stateless by default. Every request carries the whole exchange so far in `messages`, so the app keeps the list of turns and resends it each time:

```python
import anthropic

message = anthropic.Anthropic().messages.create(
    model="claude-opus-5-6",
    max_tokens=1024,
    messages=[
        {"role": "user", "content": "We are four players. Who starts?"},
        {"role": "assistant", "content": "The youngest player starts."},
        {"role": "user", "content": "And who goes second?"},
    ],
)
```

The exception is message threads, a beta feature in which the API can keep the conversation so that later requests send only the new messages. A thread is best-effort and short-lived, so the rules assistant still stores each table's full conversation itself.